**The multi-index RAG pipeline**

The multi-index RAG (retrieval-augmented generation) pipeline in the Claude Academy course Building with the Claude API joins two kinds of search into a single hybrid system. One is semantic search, which uses vector embeddings and lives in a Python class called `VectorIndex`. The other is lexical search, which uses BM25 and lives in a class called `BM25Index`. The course first builds the two separately, then unifies them so that one pipeline draws on the strengths of both approaches.